**Our policy allows `"*"` for the local Microsoft 365 connector, so Claude Desktop should send mail and Teams messages with no prompts. Why does it still ask?**

A blanket `allow` doesn't cover the connector's send tools. In Claude Desktop 18.57950.1 or later, a `toolPolicy` `allow` for `"*"` or for a wildcard such as `outlook_*` resolves to `ask` for them, so each call needs approval.

```json
{
  "toolPolicy": {
    "*": "allow"
  }
}
```

With this policy, `outlook_send_mail`, `outlook_send_draft`, `outlook_forward_mail`, `outlook_create_event`, `outlook_update_event`, `teams_send_chat_message`, `teams_send_channel_message`, and `teams_reply_channel_message` all still prompt. An `allow` takes effect for a send tool only when it names the tool exactly and comes from device management, a bootstrap server that device management names, or the Enterprise Admin Console.